**Teardown script: which verb for which thing?**

*Writing cleanup for a sandbox setup in our Anthropic organization. I keep mixing up delete and remove. Is there a cheat sheet?*

The Admin API uses three removal verbs, depending on the resource. The accessors below follow `client.beta.organization` in the Python SDK:

| Verb | Resources |
| --- | --- |
| `remove` | organization members (`.users`), workspace members (`.workspaces.members`) |
| `delete` | invites (`.invites`) |
| `archive` | workspaces (`.workspaces`), service accounts (`.service_accounts`), federation issuers (`.federation.issuers`), federation rules (`.federation.rules`) |

The `ant` CLI uses the same verbs under `ant beta:organization`, such as `:users remove`, `:invites delete` and `:workspaces archive`. Plan credentials too: archiving service accounts, federation issuers or federation rules needs an `org:admin` OAuth token, since those three resources reject API keys.